# Finding out why a traced Claude request failed

A Claude API request can fail with an error type such as `rate_limit_error`, and its OpenTelemetry request span records that type as a string. Sometimes a failure inside the API cuts off the request or its stream and no error response is sent; the Claude API's own span then records `api_error`. Request spans from the Anthropic SDK may show additional values as well. In every case the attribute to read is `error.type`.